**Avoiding a second user profile for the same customer**

To have one ID identify an end customer on the Claude API and also on Microsoft Foundry, Amazon Bedrock or Claude Models on Google Cloud (Google managed), keep profile creation in one place. Don't set up a new organization whenever you add a platform, and don't use the organization reserved for your own usage if you have one. Provided you serve end customers on the Claude API, create every user profile in the organization that serves them there.